**Questions and Answers: Reviewing Output from `k12-lesson-differentiation` for Social Studies**

Anthropic's `k12-lesson-differentiation` skill adapts a lesson into below, at and above grade-level tiers. These answers reflect the instructions its social studies reference gives Claude.

*Should Claude ask anything before producing tiers?* That depends on whether tier scope was specified. If it was not, rule R8 calls for a single combined question covering whether below / at / above are the right three tiers and whether there are particular learner needs (ELL students, IEP accommodations, reading levels). If it was, defaults are applied silently.

*Does the teacher have to supply assessment data?* No. Once the default tiered plan exists, Claude asks about recent signals such as a vocabulary check, a prior sourcing task or exit ticket results, but this is a refinement. In social studies, formative assessment data mostly shows which default barrier, vocabulary or sourcing routine, deserves more weight. The scaffold type rarely changes entirely as a result.

*How is a weak above-level extension recognized?* The test asks what new disciplinary thinking the extension demands beyond what the at-level student is already doing. Additional sources on the same argument, a mere swap of notation or vocabulary, and restatement are all grounds for rejection.

*How is the teacher plan document assembled?* The plan has `id: teacher_plan` and follows an outline in which every `##` heading turns into one section and its body supplies that section's blocks. `from_shared` blocks hold the standard, misconceptions and exit ticket, while `labeled` blocks hold the bold fields.

*Where should a reviewer look if the plan runs long?* The first place is the Worksheet tasks line. The most common overrun comes from that line restating worksheet content when it should only name it.